**Q: If my Zoom token request comes back with `invalid_client`, should I read that as bad credentials?**

Yes, that is how the Zoom plugin's guide "Backend Automation with Server-to-Server OAuth," in anthropics/knowledge-work-plugins, treats it. Its example wraps the call to `getZoomToken()`, the function that fetches the access token, in a try/catch block and inspects the error in the response:

```javascript
try {
  const token = await getZoomToken();
} catch (error) {
  if (error.response?.data?.error === 'invalid_client') {
    // Invalid credentials
    logger.error('Invalid Zoom credentials');
    alertOps('Zoom integration broken - check credentials');
  }
}
```

On `invalid_client`, the code logs the error and alerts the operations team to check the Zoom credentials. The guide refers to `oauth/troubleshooting/common-errors.md` for further help with token errors.